Lena's Claude Code mod kicks off each session by submitting a prompt from its `session.start` hook. One afternoon she sees an alarming line and worries the prompt went out twice:

```
first-mod: its session.start ran again in a fresh copy; the $.prompt.submit call it had already made was not made again
```

It didn't. Claude Code loaded the mod's module again, for instance after the hooks worker (the thread installed mods share) crashed and was replaced, and the new copy's `session.start` ran. A `$.prompt.submit`, `$.command.run`, or `$.agent.spawn` call made earlier resolves with its first result, so no prompt, command, or subagent is duplicated. Everything else in the hook ran normally. Lena has nothing to fix. Before Claude Code v2.1.292, the call did run a second time.